**Diagnosing a 400 after the advisor was taken out of `tools`**

When a Claude API request fails with a 400 right after the beta advisor tool (one model consulting another) was removed, there are two causes to look for. An advisor call may still be pending. Or the removal invalidated thinking blocks in the history while the history-editing check is enforced, as it is for every account on Claude Opus 5.6, Claude Sonnet 5.6, Claude Fable 5.2 and Claude Mythos 5.2. Provided the `advisor-tool-2026-03-01` header is still sent, earlier consultation results are not to blame: `advisor_tool_result` blocks are accepted, and the advisor is merely unavailable that turn.